"To spot a pattern over many requests, someone has to hold on to those requests. So who holds them?" A cloud architect at a manufacturing firm raises this while evaluating how Claude usage gets checked for abuse.

Under Anthropic's Enterprise Frontier Safeguards (EFS), her own company holds them. The pattern search is called automated safety monitoring. It is Anthropic's second defensive layer, beyond the classifiers that screen requests one at a time, and it looks for patterns of misuse across many requests. Through EFS, Anthropic provides this layer without storing any customer data, because the monitoring system analyzes data stored entirely on infrastructure that the customer controls. The architect's team supplies that storage for inputs and outputs.